A board at a community theater asks for two Claude API features on its website: a seat suggester and a helper that explains the refund policy. The developer wants to control what visitors see in both, and he hopes a single request design can serve the pair.

Claude Platform has two guardrails that limit output in a non-promptable offering, meaning one whose limits the product enforces. Structured outputs suit the seat suggester: Claude returns values such as seat IDs, the code looks them up, and the site shows its own data instead of free text. Citations suit the policy helper, which replies in sentences: Claude answers only from the theater's content, and each reply is checked against it with citations before display.

Citations and structured outputs can't be combined in one request, so the two features need separate requests, each using its own guardrail.